A student building a travel chatbot wrote a Python function that fetches the weather, then sent Claude only the traveler's question. Claude never asked for the function to be run, and he could not see why.

His request is missing half of what Claude's tool use needs. Tool use is the mechanism that lets Claude request functionality that the developer's own code provides. The developer sends a request that includes both a user message and a tool schema. The tool schema describes the additional functionality being exposed to Claude.

For the travel bot, the request carries the message "What's the weather in San Francisco?" together with a schema such as `get_weather_schema`. Claude can then analyze the question, decide that it needs the tool, and reply with a tool use request that his server executes.